Marisol runs a bakery and checks her numbers between the morning bake and the lunch rush. She wants to know how the week went, and she has no time to dig through a spreadsheet for the answer. Her brother, who helps with the books, does want the spreadsheet.

The report-builder skill in Anthropic's small-business plugin, published in the anthropics/knowledge-work-plugins GitHub repository, covers both needs. Its output template tells Claude to produce two artifacts on every run, in a set order: a chat summary first, then an XLSX workbook, which is a spreadsheet file. The template ranks them plainly: "The summary is the product. The workbook is the appendix." Marisol reads the summary in the chat and has her answer. The workbook comes attached, with the supporting tables and the raw data for her brother.